`client.beta.organization.analytics` in the Anthropic SDKs does not correspond to a single API. The Claude Enterprise Analytics API sits there and is meant for Claude Enterprise organizations. The separate Usage and Cost Analytics API shares the accessor through `.analytics.usage` and `.analytics.cost`, and it serves Claude Console organizations as well as Claude Enterprise ones.